After a one-line configuration edit, the server behind a bakery chain's ordering assistant won't start. The developer had wanted every outgoing model call to carry a flag marking it as trial traffic, and wrote the value as a bare `true`.

On a self-hosted Claude Managed Agents server, `inference.headers` is the right place for such a flag. It is a map of header name to value that the server adds to every model call, and it is empty by default. It can be set only in the YAML settings file, since it has no environment variable. The failure comes from quoting: the server refuses to start when an unquoted value is one that YAML doesn't read as text, such as `true` or `0042`. Quote every fixed value:

```yaml
inference:
  headers:
    x-trial-traffic: "true"
    x-store-number: "0042"
```